**Experienced Go dev here. The Anthropic SDK expects a params struct in one spot, but I want the JSON there to be a bare value and not an object. Is there a type-safe escape hatch?**

Use the generic function `param.Override` from the Anthropic Go SDK's `param` package. You name the struct type as the type parameter and pass the custom value to send in its place. With `anthropic.FooParams` as a placeholder for the real struct type:

```go
// Serializes as the number 12, not as an object
custom := param.Override[anthropic.FooParams](12)
```

It differs in scope from `.SetExtraFields(map[string]any)`. That method adds or overwrites individual keys in the request body, whereas `param.Override` substitutes your value for the struct as a whole.